A reference manual vanished from the uploads that an appliance-repair assistant relies on. The developer searches AWS CloudTrail's control-plane records for the deletion, finds workspace changes there, and sees no trace of the file.

He is searching the wrong category. On Claude Platform on AWS, CloudTrail treats vault, webhook, workspace, external key, telemetry destination, compliance and rate limit increase request actions as Management events. Every other action is a Data event, the class for high-volume, data-plane operations.

`DeleteFile`, which authorizes `DELETE /v1/files/{id}`, is a file action and therefore a Data event. The same class holds inference actions such as `CreateInference`, along with batch, model, skill, user profile, and usage and cost actions. Claude Managed Agents actions are Data events too, apart from the vault and webhook actions. To trace the missing manual, he has to look for `DeleteFile` among Data events.